Marcus publishes a podcast and pays some editors through PayPal and others through Stripe. Neither account is connected to Claude, so he has been asked to upload files from both, and he can't remember where the download buttons are.

The answer is in the CSV fallback of the tax-season-organizer skill, which belongs to Anthropic's small-business plugin. The fallback applies if any connector is unavailable, and it gives an exact route for each payment processor. In PayPal, the transaction history is exported via Activity → Download → CSV. In Stripe, the payout report is exported via Dashboard → Payouts → Export.

Those two files are what the skill needs from the processors, because its year-end mode totals payments to each recipient for the year. The fallback also asks for a profit and loss export from the ledger.